**Q: I'd like to stay current, so I can reference the `validate-plugins` action at `@main`, right?**

No. The README for `validate-plugins` in anthropics/claude-plugins-community says to always pin to a commit SHA and never to `@main`. Its pull request example grants `contents: read`, checks out the repo with `actions/checkout@v4` and `fetch-depth: 0`, and then calls the action at a pinned SHA:

```yaml
    permissions:
      contents: read
    steps:
      - uses: actions/checkout@v4
        with:
          fetch-depth: 0
      - uses: anthropics/claude-plugins-community/.github/actions/validate-plugins@<PINNED-SHA>
        with:
          marketplace-path: .claude-plugin/marketplace.json
```

Replace `<PINNED-SHA>` with the commit you are pinning to. The example passes `marketplace-path: .claude-plugin/marketplace.json`, which is also the default value of that input.